# Where to look: tokens, secrets and warnings with mcpdo

MCP Inspector v2 runs a background daemon, `mcpdod`, so that `mcpdo` connections survive between commands. Use this guide to pick the right location for each question. The daemon directory mentioned below defaults to `~/.mcp-inspector`.

**If you want the credential that lets `mcpdo` commands talk to the daemon,** it is in `mcpdod.token` in the daemon directory. This is the IPC bearer token, stored with mode `0600`. Its life follows the process: the file is written at start, and a clean shutdown such as `mcpdo daemon stop` removes it.

**If you want OAuth state or stored secrets for your MCP servers,** `mcpdod.token` is the wrong file. The daemon has no separate credential storage. It uses the `oauth.json` file and the secret store shared with the Inspector's other clients, and all of the Inspector's secret storage rules carry over without change. Secrets go to the OS keychain when the host has one. On a keychain-less host, mcpdo falls back to the shared `secrets.json` file, which stays plaintext unless you provide a key. An explicit `MCP_INSPECTOR_SECRET_STORE=memory` setting still wins over that fallback.

**If you want to see whether the daemon warned about the secret store,** open `mcpdod.log`. The warning is written there, and mcpdo also prints it once per `connect`.

**If the daemon fails to launch,** the same log is the place to start, because startup failures are written to it.

**If you want output from an earlier run,** `mcpdod.log` will not have it. The file captures the daemon's stderr with mode `0600` and is created anew at every start.